Among the long-deprecated features removed in version 1.x of the `anthropic` Python SDK is the Text Completions API. A project on 0.x that still depends on it needs changes when moving up. Four names give the old API away in source files: the method call `completions.create`, the parameter `max_tokens_to_sample`, and the prompt identifiers `HUMAN_PROMPT` and `AI_PROMPT`.